**How a Messages request links application and API spans**

A Messages request sent through the Anthropic SDK can form a chain: the application's current OpenTelemetry span, then the SDK span, then the Claude API's span. With no current span at the time of the call, the SDK span starts the chain with no parent. The link to the API side is the `traceparent` header, which names the API span's parent. Omit that header and the API span is parentless. The SDK span and the API span in this chain are both named `anthropic.messages.create`.